On a machine with several Python commands on the `PATH`, such as both `python3.12` and a plain `python3`, the versioned command is the one used for Claude Code's in-session security reviews. That is the selection rule of the security-guidance plugin: names from `python3.13` down to `python3.10` are preferred, and the generic commands `python3`, `python`, and `py -3` serve as fallbacks when no versioned interpreter in that range is found.